No human is involved when Anthropic first checks a workspace's prompts and responses for misuse, since systems alone do that work. People enter at a later stage, and only a small, specialized group of approved Anthropic reviewers can look at the results of the check. Their access depends on a workspace setting being on. The machine stage is called automated safety monitoring, and the setting that permits the human stage is Anthropic Human Review.